**Why a server-side fallback attempt was billed at fast speed**

Two conditions together make a Claude API fallback attempt run fast and cost fast-speed rates: the refused request asked for fast mode, and you have fast mode on the model that takes over. If either is missing, or the fallback model has hit its fast mode rate limit, standard speed applies. The request field behind this is `speed: "fast"`. To depart from the rule for one model in server-side fallback, put `speed` on that model's fallback entry, which takes precedence.